Where a security setting was edited affects what each linked organization holds in the Compliance API Activity Feed. An organization whose settings page was used for the edit keeps the original activity, and the other organizations that the setting applies to receive copies, each with its own `id`. No other kind of setting change is copied. The copied types are limited to `org_sso_toggled`, `org_domain_sso_enforcement_updated`, `org_connector_domain_guard_updated`, and `org_compliance_api_settings_updated`.